Ten tools for company research, all prefixed `get_company_`, appear in a single Claude marketplace plugin. Those named for deals and funding are `get_company_acquisitions`, `get_company_funding_rounds` and `get_company_ipos`. Two are named for financial figures: `get_company_latest_revenue` and `get_company_latest_valuation`. Two are named for signals: `get_company_news_signals` and `get_company_investor_interest_signals`. The remaining three are `get_company_profile`, `get_company_intelligence` and `get_company_competitors`. The plugin is Specter, which researches companies, founders and investors directly in Claude.